**Agent Proxy and Claude Tag credentials**

Agent Proxy is the Claude Tag component that injects connector credentials at the network boundary. A connector is Claude's own credential for a tool, such as a Datadog API key, and the sandbox is the isolated space where Claude does channel work. The injection happens outside that sandbox. Agent Proxy also enforces which hosts are reachable: a request to a host the admin hasn't allowed is blocked, not sent.